The hash function behind `name_hash` and `email_hash` on a Claude Platform user profile is yours to choose, and your code computes the values before sending them in `external_user_details`. Anthropic uses these hashes to see which of your user profiles have a name or email address in common. Only values computed the same way match, so apply one function to every user profile and treat case and whitespace identically each time.